**Q: Never read CEL before. Which tokens get past this `condition` on a Workload Identity Federation rule for the Claude API?**

```text
claims.sub.startsWith("repo:acme-corp/") && claims.ref in ["refs/heads/main", "refs/heads/release"]
```

This Common Expression Language (CEL) expression is `true` only when both halves hold: the JWT's `sub` starts with `repo:acme-corp/`, and its `ref` is either `refs/heads/main` or `refs/heads/release`. A token with `sub` of `repo:acme-corp/api` and `ref` of `refs/heads/main` satisfies it. The same subject with `refs/heads/hotfix` fails, and so does `repo:other-org/api` on `refs/heads/main`.

`claims` is the only variable available to a condition. It is a map of the full decoded JWT claim set, and nested objects are accessible as nested maps.